Travis Bryant of Anthropic began his account propensity scoring project in Claude Cowork, which scores accounts so that account executives can prioritize their territories, by defining two scoring rubrics with Claude. Each had five dimensions. One rubric was for tech accounts and the other for industries, his term for the rest of the mid-market book. The tech dimensions were agent opportunity, internal transformation, AI commitment, white space against existing spend, and industry fit.